One unquotable part does not have to hold up the rest of a multi-line inquiry. If a line lacks a quantity or carries a null `material`, the remaining lines are quoted and the blocked line is listed with its reason. If the estimator has ruled a line out, shown by `line_bid_decision` being `declined`, the other lines again go ahead and that line appears as not quoted on the estimator's decision. These line-level blocks are what the claude-for-manufacturing plugin's intake form contract requires of its consumer skill, `quote-build`.